**Which call comes first when I spin up a multiagent session on Claude Managed Agents: the session or the agent config?**

The agent config. The sequence has two steps:

1. Update the coordinator (the agent that will delegate to others) with its `multiagent` configuration. This is a top-level agent field, so it goes through `client.beta.agents.*`.
2. Create the session through `client.beta.sessions.*`, referencing that coordinator.

The roster of subagents lives on the coordinator, so `sessions.create()` is never the place to supply it. Managed Agents is in beta, and the SDK sets the `managed-agents-2026-04-01` beta header automatically on both groups of calls. Multiagent needs no additional header.